The refusal retry pattern, where application code resends a request declined with `stop_reason: "refusal"` to a different Claude model, supports twelve models. Haiku has one, `claude-haiku-5-5`. Sonnet has two, `claude-sonnet-5-5` and `claude-sonnet-5-6`. Opus has `claude-opus-5`, `claude-opus-5-5` and `claude-opus-5-6`. Fable has `claude-fable-5`, `claude-fable-5-1` and `claude-fable-5-2`, and Mythos has `claude-mythos-5`, `claude-mythos-5-1` and `claude-mythos-5-2`.